**Verification prompt for the Claude Tag Linear connector**

This prompt checks whether Linear is connected to Claude Tag:

```text
@Claude what can you access from this channel?
```

Send it in a new thread, in a channel where the Linear connector is on. Claude replies with a list of what it can access from that channel, and Linear is on the list once the connector is live.